# Four misreadings of cache diagnostics, corrected

Cache diagnostics, stable on the Claude API and on Claude Models on Google Cloud (Anthropic managed), compares a request with the earlier one named in `diagnostics.previous_message_id` and reports where the prompt prefix diverged. These four beliefs about its output are wrong.

**"A `null` in `diagnostics` proves that my two requests matched."** Sometimes it does: `null` is returned when nothing diverged before the last cache breakpoint. The same value appears when the request carried no `diagnostics` object at all, and on a first turn where `previous_message_id` was `null` and no earlier request existed to compare.

**"`previous_message_not_found` means I altered something."** It is no evidence of a change. The API stores a fingerprint of each opted-in request, and this type says that none exists for the id supplied. Usually the earlier call omitted `diagnostics`, ran in another workspace, or happened too long ago. Opt in on every turn and avoid long gaps between turns.

**"Every parameter change gets its own `*_changed` type."** Only the model, system prompt, tools and messages have one. When `model`, `system` and `tools` match but `tool_choice`, `thinking`, `context_management`, `output_config`, `output_format` or the set of active `anthropic-beta` headers differs, the type is `unavailable`. Hold those prompt-affecting settings steady for as long as the cached conversation lasts.

**"`cache_missed_input_tokens` can go on a cost report."** The integer accompanies `model_changed`, `system_changed`, `tools_changed` and `messages_changed`, and it approximates the input tokens that followed the divergence. Since it is worked out from byte lengths ahead of tokenization, it is a magnitude indicator and not a billing figure. Expect it to differ from `usage.input_tokens`, and occasionally to exceed it.